On his first week with Claude Code, a graduate student named Wen is tempted to wire up fully automatic delegation for his simulation code before he knows what he will actually need.

Anthropic's April 7, 2026 subagents guide advises the opposite order. Subagents are isolated Claude instances that do a task and return the result, and hooks, commands that fire on lifecycle events, are what the guide calls the most automated approach to orchestrating them. The better starting point is conversational prompts or CLAUDE.md instructions. Wen should notice which requests keep recurring and add automation, such as hooks, later as his workflows mature. The guide also says Claude's automatic invocation is helpful, but that knowing when to delegate research, parallelize work and request a fresh perspective produces better results than leaving it to chance.